**Seven HTTP methods for Claude Tag Bundle Domains**

Seven HTTP method values can be named in connection with a Claude Tag Bundle Domain, which is an allow or block entry on a Bundle: `"GET"`, `"HEAD"`, `"POST"`, `"PUT"`, `"PATCH"`, `"DELETE"` and `"OPTIONS"`. In the beta organization part of the Claude API, the type that holds one of these method strings is called `BetaClaudeTagBundleDomainMethod`.